The catalog-listings skill in Anthropic's anthropics/commerce-agents repository specifies how Claude should present the findings of a listing-content audit. Findings are ranked by impact, each has a fix attached, and they are grouped by kind of fix. The stated aim is that the operator, the staff member working with the merchant agent, approves a pattern instead of working through complaints one at a time.